**Polling interval for Compliance API activity events?**

*I'm writing a job that pulls events on a schedule. What lag should I plan for, and can I backfill my own store later if the job breaks for a few months?*

Plan for about a minute. The Activity Feed, the Compliance API's record of who did what and when in your organization, makes a new event queryable within 1 minute of the moment it occurs. A broken job is recoverable too: the feed holds 6 years of organization activity, so a gap of a few months in your own copy is well inside the retention window. That window only contains activity that was recorded, which generally begins when the Compliance API was first enabled for your organization.